An `owner/*` entry in a Claude Tag Bundle covers all repositories that Claude's GitHub App reaches in one GitHub organization. To remove one of them with the Claude Tag API (beta, Claude Enterprise only), replace the entry with the repositories to keep. Afterward, the list no longer covers repositories the App reaches later. The replacement counts as adding repositories, which organizations with restricted changes can't do.